# Questions and Answers: Course Corrections in Firecrawl's Claude Tag Threads

The software startup Firecrawl tags Claude into its Slack threads through Claude Tag, Anthropic's agent for team channels. These answers draw on Anthropic's case study, which says Firecrawl ran Claude Tag on Claude Opus 5 and then Claude Opus 5.5 but does not tie the episodes below to either version.

**Can a second teammate change work that someone else requested?**
At Firecrawl this happened with an admin panel feature. Head of Support Engineering Micah Stairs asked Claude for a lookup of teams by their slug, meaning a short text identifier. Testing by Developer Support Engineer Gaurav Chadha showed that generated default slugs needed to work as well, so Claude updated the existing pull request. About three hours separated the first request from the merge, and everything stayed in one Slack conversation. Cofounder and Chief Growth Officer Eric Ciarla said: "One person can request a change, another can identify an edge case and Claude can update the same pull request in the same conversation."

**Was Claude's first diagnosis always right?**
No. When a follow-up question in Firecrawl's agent product brought up the previous answer's results table, Claude initially blamed frontend polling for results and flagged the server as another possibility. Its test of its own fix showed that the bug persisted. Further investigation found that the agent's backend sandbox was saving files one folder too deep. A nine-line fix passed all four production QA checks, and the team closed the frontend pull request instead of shipping it.

**What was Firecrawl planning next?**
More systematic pull request testing was the team's next project. Ciarla also said he would like to spread the workflows that help to the rest of the company, naming research gathering, launch material preparation and answering questions about Firecrawl's data.